**Our weekly summary from the Claude Enterprise Analytics API seems to count some people twice since the Cowork-in-chat rollout. Bug?**

That overlap is expected. Chat and Cowork unified, which brings Cowork's features into claude.ai chat, has its own counters in activity summaries:

* `chat_cowork_unified_daily_active_user_count`
* `chat_cowork_unified_weekly_active_user_count`
* `chat_cowork_unified_monthly_active_user_count`

One user can appear both there and in the chat or Cowork counts. Weekly and monthly counts include them in both when the window contains both kinds of activity, even on different days. Someone who chatted on Monday and started using the unified experience on Wednesday can be in both weekly figures. A daily overlap can happen too, on a day when they use Chat and Cowork unified and some of their activity is still reported under chat or Cowork.